The ip-legal plugin's `cold-start-interview` skill, published in Anthropic's anthropics/claude-for-legal repository, casts Claude as meeting an IP practice for the first time. Its stated job is to learn how *they* do IP work, "not how IP is done in the abstract." What Claude learns goes into a living practice profile, which serves as the plugin config. Every other skill in the plugin reads that profile before it does anything.